**Q: Skills from my claude.ai account keep showing up in Claude Code on my terminal, and I never installed them there. Why, and how do I stop it?**

Terminal sessions where you sign in with your claude.ai account sync the skills enabled for that account, because `syncClaudeAiSkills` is unset by default. A value of `true` behaves the same as unset. To stop the download, set it to `false`:

```json
{
  "syncClaudeAiSkills": false
}
```

Claude Code then stops downloading synced skills, and it can move the ones already downloaded to a `.trash/` folder. Put the key in user, local, or managed settings, or in a file passed with `--settings`.